**Q: New to Claude in Excel. What does a really good request look like?**

One of the strongest moves with the Claude add-in in Excel is variance commentary, where Claude compares actual results to a plan and writes up the differences. For example:

```text
Pull the actuals from the Q3 sheet, compare them to the Q3 plan in the same workbook, and write the variance commentary in column F next to each line item.
```

The request names where the actuals live (the Q3 sheet), what to compare them with (the Q3 plan in that workbook), and where the output goes (column F, beside each line item). Claude works on the workbook you have open, so the commentary is written in the sheet itself.